A risk owner reviewing write access for Claude Enterprise should be shown which workflow needs it, which group carries it, and how the risk of Claude changing a system compares with the lower risk of Claude only reading it. The administrator brings this for each write-access entry in the plan. Those entries come from a record that names every application Claude will reach, its recipients, and its read-only or read-write depth, which is the connector table.